# Incident drill: a poisoned supplier list

*A practice scenario for teams using memory stores (beta) with Claude Managed Agents.*

**Setup.** A purchasing agent reads output from a third-party catalog tool. Each of its sessions attaches a memory store, a persistent set of text documents, holding approved suppliers. The resource entry has no `access` field.

**What goes wrong.** With `access` omitted, the store is attached as `read_write`. A prompt injection hidden in the tool output succeeds, and a bogus supplier is written into the store. Every later session reads the entry as trusted memory. User prompts and fetched web pages could have delivered the same attack.

**Tracing it.** Memory activity has no event type of its own. In the session's event stream, look through the ordinary `agent.tool_use` and `agent.tool_result` events for the tool call that touched the store's directory. The write also left a memory version, an immutable record of the change, attributed to that session.

**Cleaning up.** Stores can be managed directly through the API, and correcting bad memories is one of the intended uses, along with review workflows and seeding. Begin with an inventory in Python, where `client` and `store` already exist:

```python
page = client.beta.memory_stores.memories.list(
    store.id,
    path_prefix="/",
)
for item in page.data:
    print(item.type, item.path)
```

Results arrive in a stable order defined by the server. Fix the affected memory with `client.beta.memory_stores.memories.update()`.

**Preventing a repeat.** The agent only looks suppliers up, so new sessions attach the store with `"access": "read_only"`. That mode is enforced at the filesystem level, and the mount rejects writes. The same choice suits reference material, shared lookups and any other store the agent doesn't need to modify.